`CreateShareRender()` creates the SDK child HWND (window handle) used for screen share content in Custom UI mode of the Zoom Meeting SDK for Windows. This child sits inside the app's parent window and has its own D3D (Direct3D) surface, separate from the surface that carries participant video. The share surface requires `HandleWindowsMoveMsg()` for resync with DWM, the Desktop Window Manager.